An electronic musician wants swirling line patterns for a live show. She would prefer images produced by a program over ones drawn by hand, and she wants to adjust settings until the look suits her.

The Document Skills plugin in the Claude marketplace includes a skill for this, called algorithmic-art. It creates algorithmic art using p5.js, with two features named in its description: seeded randomness and interactive parameter exploration. The second one matches her wish to try different settings.

The description also says when to use it. It is meant for requests such as creating art using code, generative art, algorithmic art or flow fields. If the musician asks Claude for a generative piece or a flow field, her request uses the same terms that algorithmic-art lists.